Reading and changing the Claude Tag settings on a Slack channel or workspace can be done from an organization's own systems, provided the organization is on Claude Enterprise. Anthropic announced endpoints for both operations on October 23, 2026, with beta status. Together those endpoints make up the Claude Tag API.